**Dropping a home-made trimming wrapper**

A weather-station hobbyist turned developer pipes every command her agent runs through a wrapper that chops the output, fearing that printing a year of sensor readings would swamp the model.

Claude Managed Agents (beta) already handles oversized results. When a tool output exceeds 100,000 characters, which is about 25,000 tokens, it is automatically written to a file in the sandbox, the environment whose filesystem the agent's file tools work on. The model receives a truncated preview together with the file path, and it can read the full content from there.

Unlike the wrapper, which throws readings away, this keeps the complete output available. The `read` tool in `agent_toolset_20260401` reads files from the sandbox filesystem, and `grep` searches text using regex patterns.